Amara manages the rollout of Claude Code to a hundred engineers and wants to know what share of people answer when it asks them to rate a session. Matching prompts to answers by user and time of day has proved unreliable.

Claude Code logs the OpenTelemetry event `claude_code.feedback_survey` (`event.name` `"feedback_survey"`) when a session quality survey is shown or answered. Two attributes do the matching for her. `event_type` gives the survey lifecycle event, for example `"appeared"`, `"responded"`, or `"transcript_prompt_appeared"`. `appearance_id` is a unique ID that links the events emitted for one survey instance.

Amara groups events by `appearance_id`, counts the IDs that have an `"appeared"` event, and counts how many of those also have `"responded"`. The three `event_type` values are examples, so she filters for the ones she needs explicitly instead of assuming no others exist.